**Context compaction and Agent Skills content**

Context compaction is the truncating or summarizing of older messages when an agent's context window fills up. An agent that does this and supports Agent Skills should exempt skill content from pruning, because skill instructions are durable behavioral guidance. Losing them mid-conversation silently degrades the agent's performance, and no visible error appears. The model continues operating, but without the specialized instructions that the skill provided.